Coordinating many subagents through a script is the job of dynamic workflows in Claude Code. The script is written by Claude, you save it from `/workflows`, and from then on you run it as a slash command of the form `/<name>`. On disk, these saved scripts are the `.js` files in the `workflows/` folder, kept either in a project's `.claude/` directory or globally under `~/.claude/`.